**Where's the switch to make Claude learn from the edits I make to its Outlook drafts?**

You can't enable it yourself. In Claude for Outlook, learning draft preferences from your edits to drafts is off unless Anthropic turns it on. While it is on, three things happen. The add-in saves your edits to drafts on the device. It sends those edits to the model endpoint, the service that runs Claude for your deployment, to build the draft preferences. And it adds a summary of the draft preferences to the Instructions field in Settings, where you can see it.